A hobbyist publishes a tutorial on a birdwatching-log agent that runs on a home server and remembers sightings between outings. The fact box at the end has an empty row for HIPAA status, and the author wonders whether the answer varies by feature or by where the agent runs.

It doesn't vary. Claude Managed Agents (beta) is not eligible for HIPAA, and that applies to all of its sub-features. Memory stores in self-hosted sandboxes, which this agent uses for its sighting notes, are included, so the row reads "Not eligible."

The zero data retention (ZDR) row also reads "Not eligible," except for self-hosted Managed Agents under Legacy ZDR. Both statuses cover these endpoints:

- `/v1/agents`
- `/v1/sessions`
- `/v1/environments`